Having retired one peripheral program, the engineering vice president at an insurer asked how to reach the systems at the heart of the business without starting from scratch each time. The month 3+ phase of the example timeline in Anthropic's Code Modernization Playbook covers this expansion. Teams take on increasingly complex systems, such as core actuarial engines, real-time risk modeling platforms and integrated policy calculation systems. AI agents now draw on accumulated knowledge, reusing proven conversion patterns, identifying common anti-patterns before they cause issues and suggesting architectural improvements beyond translation. The playbook has teams establish a "modernization factory" approach: parallel teams working on different systems, shared libraries of conversion utilities, automated testing frameworks and continuous knowledge capture.